**Q: We serve ten towns. Copying one service page ten times and changing the town name is an easy way to get found in each, isn't it?**

Anthropic's small-business plugin advises against that. The content rewrite guide in its seo-ai-visibility skill states the rule for location pages, meaning pages devoted to a single town or area, as "Real local pages, or none." It names this exact tactic: ten pages with only the town name swapped are duplicate content. According to the guide, the copies fail on two fronts, since search engines discount them and AI assistants learn nothing from them. The choice it leaves is between pages with real local content and no separate town pages at all.